Customers of a warehouse-software vendor reach Claude through different platforms, and the vendor wants one way to hand over reusable floor plans and packing manuals that works for all of them. The architect is deciding between plain requests and agent sessions.

Uploading through the Files API and citing the returned `file_id` in Messages API requests is the portable design. That combination works on all four supported platforms: the Claude API, Claude Platform on AWS, Claude Models on Google Cloud (Anthropic managed), and Microsoft Foundry (hosted on Anthropic). The ID goes in a `document`, `image` or `container_upload` block.

Coverage is narrower with Managed Agents, where uploaded files are mounted in a session's sandbox or cited in a `user.message` event. Files API use with Managed Agents is listed only for the Claude API, Claude Platform on AWS, and Claude Models on Google Cloud (Anthropic managed), so a session-based design leaves out Foundry customers.